A service account (`svac_...`) is a named, non-human identity that lives at the organization level of an Anthropic organization. It serves as the principal behind two kinds of credential: a service account key, and a federated token issued through Workload Identity Federation. A human user has an email, a password, and a Claude Console login, while a service account has none of the three.